**Q: Staring at an empty `description` field for my first Claude tool. Could you show me a real one to imitate?**

A: Take the one from `get_quote`, the insurance tool in Anthropic's customer support agent guide (Python SDK):

```python
"name": "get_quote",
"description": "Calculate the insurance quote based on user input. Returned value is per month premium.",
```

It has two sentences with two jobs. The first says what the tool does: it calculates an insurance quote from what the user provided. The second says what comes back: a premium per month. The individual arguments are not explained in this field. Each of the five properties in the tool's `input_schema` (`make`, `model`, `year`, `mileage` and `driver_age`) carries a separate `description` of its own, such as "The age of the primary driver."